Moving from a coordinator with several subagents to one agent loop takes evals, prompt cleanup, iterative comparison and cost tuning. Four Claude API skills match those jobs in order: `/claude-api build-eval`, `/claude-api prompt-audit`, `/claude-api hillclimb` and `/claude-api cost-optimize`. Anthropic described the set as recently released, and as help for most of the migration work, in Diane Sarkis's October 22, 2026 article "Building agents: When to fold subagents into your main agent loop."